Starting Claude Code with `--safe-mode` makes it take the custom status line and the custom file suggestion command from organization-deployed managed settings alone. The same restriction applies when `allowManagedHooksOnly` is set, and when `disableAllHooks` resolves to `true` outside managed settings after precedence among settings files is applied. The two keys affected are `statusLine` and `fileSuggestion`. A managed `disableAllHooks` or an untrusted folder has a stronger effect that Claude Code checks first: both keys are turned off completely.